**Code review: a deploy script for a Claude Enterprise plugin**

The script uploads builds through the Plugins API to a pinned plugin, meaning uploads are stored and served only once promoted. Its logic, in outline:

```
if a build passed its scan:
    POST /v1/organizations/plugins/{plugin_id}
    {"served_version_id": "<the new version's ID>"}
else:
    skip the request
```

**Comment 1: keep the promote call.** It has the right shape. The rollback path needs no other endpoint: send an earlier version's ID in this same body.

**Comment 2: remove the skip.** A run without a promotion should still send the request, naming the version you want served even if it already is. Each success sets the pin through the API anew and cancels any wait.

**Comment 3: persist the IDs you set.** Someone suggested reading `served_version_id` from the plugin and sending it back. That value might be a version saved in claude.ai, so use the ID the pipeline stored. Pinning always stops our uploads from being served unpromoted, but it does not always stop a version an administrator saves in claude.ai.

**Comment 4: the installation step has a side effect.** The script also runs this Python SDK call:

```python
setting = client.organization.plugins.installation_settings.update(
    "organization",
    plugin_id="plugin_01Hq3vX8kZcN2mB7pR4tY9wL",
    installation_preference="required",
)
```

Here `client` is `anthropic.Anthropic()`, and passing `"organization"` as the target sets who can use the plugin organization-wide. The result exposes `plugin_id` and `installation_preference`, which are worth logging. From this call on, the plugin no longer inherits its marketplace's default setting. Removing the organization-wide setting restores that inheritance.